`hostcontextchanged` is an event of the `App` class in the MCP Apps SDK. An MCP App view, one rendered instance of the app's UI in Claude, should lay itself out again every time the event fires. The display mode and the size both change during a view's life, such as when the user drags the side panel's edge, moves the view to full screen, or narrows the window. The `addEventListener` call in this TypeScript requires `@modelcontextprotocol/ext-apps` 1.4.0 or later, and `app` is the view's `App` instance:

```ts
function layOut() {
  const size = app.getHostContext()?.containerDimensions;
  document.body.classList.toggle("compact", !!size && "width" in size && size.width < 600);
}

app.addEventListener("hostcontextchanged", layOut);
await app.connect();
layOut();
```